`next_page` is the response value that continues a list in the Claude Tag API. A list request, such as `GET /bundles` under `https://api.anthropic.com/v1/organizations/claude_tag`, returns 20 items by default. Sending the `next_page` value back as the `page` parameter returns the following page. The Claude Tag API, which manages bundles for Slack channels, is in beta and available to organizations on a Claude Enterprise plan.